**Choosing the ref and the location of a mounted repo**

By default, a GitHub repository cloned into a Claude Managed Agents session (beta `managed-agents-2026-04-01`, Anthropic-hosted `anthropic_cloud` environments) lands at `/workspace/<repo-name>`, so `anthropics/claude-cookbooks` appears at `/workspace/claude-cookbooks`. Placing it somewhere else is the job of `mount_path`. Fixing which code the session gets, whether a branch or a commit, is done with `checkout`, shown here in Python for a branch:

```python
"checkout": {"type": "branch", "name": "main"}
```

Both settings belong to the session's `github_repository` resource.